**Q: I always assumed Claude either retains all its earlier reasoning in a long conversation or discards all of it. Which one is right?**

No single rule covers every model. On the Claude API, Claude's reasoning comes back in thinking blocks, and which blocks from previous turns are kept depends on the model you call. Check that behavior for your specific model, and check again when you switch.

What your application sends is a separate matter. Return each assistant turn exactly as it arrived, with its `thinking` and `redacted_thinking` blocks. If a block is edited, reordered or dropped from a run of blocks, the API answers with a 400 `invalid_request_error`. The offending block can sit in any assistant turn, although the error text mentions the `latest` assistant message.